Which parts of a webhook registration does your own encryption key cover? For organization webhooks (in beta on the Claude API), the answer depends on the default workspace, because that is where Anthropic stores every endpoint registered at `/v1/organizations/webhooks`. If a customer-managed encryption key is in use there, Anthropic applies it to the signing secret and to the `name` and `description` values. An endpoint's `url` falls outside that coverage, as do its other fields.